**The policy message persists although the helper returns all limits**

An administrator may add every missing limit to the output of a Claude Code `policyHelper` and still see Claude Desktop report that the organization's policy isn't fully applied. On older releases this is expected, since they treat any helper-supplied managed settings as a replaced policy, in SSH and WSL sessions as well as local ones. The remedy is an app update to Claude Desktop 19.56994.0 or a later version.